`delegation_result_policy` controls whether members review results before Claude posts them, for Claude Tag tasks that use a member's personal connectors, and it takes effect only on the Enterprise plan. Owners set it for the whole organization, on the organization-level agent. One exception exists: a value that was stored earlier on a workspace's agent or a channel's agent can still apply in that workspace or channel. The field appears on `ccr_agent_created` activities, which record new Claude Code agents in the Claude API's compliance activity feed.